A technical writer drafting a plan has a two-sentence question for reviewers, and has copied an earlier form so that two groups of radio buttons carry the same name. Both need fixing under the html-plan plugin's rules for `doc-ask`, the block that holds a decision as a form.

The first `<p>` inside the block is the question, and it may run 15 words at most, so her wording has to be cut. Control names must be unique on the page, so the copied group needs a `name` of its own. This block has an eight-word question and uses the name `retry` for a single radio group:

```html
<doc-ask id="retry">
  <p>Should a failed send retry on its own?</p>
  <label><input type="radio" name="retry" value="3" checked> Yes, 3 times, 5 minutes apart</label>
  <label><input type="radio" name="retry" value="no"> No</label>
</doc-ask>
```